# Reference: `AuthResult` Codes in the Zoom Windows SDK

When a Windows app authenticates with the Zoom Meeting SDK using a JWT (JSON Web Token), the outcome arrives in the `onAuthenticationReturn` callback as an `AuthResult` value. The Zoom plugin, a partner-built Claude plugin in Anthropic's knowledge-work-plugins repository, lists seven of these values in its Windows authentication guide.

| Code | Enum | What it means | Suggested action |
|---|---|---|---|
| 0 | `AUTHRET_SUCCESS` | Authentication succeeded | Continue to join the meeting |
| 1 | `AUTHRET_KEYORSECRETEMPTY` | SDK Key/Secret empty | Check the JWT token |
| 3 | `AUTHRET_JWTTOKENWRONG` | Invalid JWT | Regenerate the token |
| 4 | `AUTHRET_OVERTIME` | Request timeout | Check the network |
| 5 | `AUTHRET_NETWORKISSUE` | Network problem | Check firewall/internet |
| 7 | `AUTHRET_CLIENT_INCOMPATIBLE` | SDK version mismatch | Update the SDK |
| 10 | `AUTHRET_JWTTOKENEXPIRED` | JWT expired | Generate a fresh token |

Zero is the only success value in the table. Codes 1, 3 and 10 direct the developer to the token, codes 4 and 5 to connectivity, and code 7 to the version of the SDK.

For `AUTHRET_NETWORKISSUE` (code 5) or a timeout, the guide gives a longer list of things to try:

- Check the internet connection.
- Verify that zoom.us can be reached from a browser.
- Review the Windows Firewall settings.
- Consider proxy configuration, which may be needed if the machine is behind a corporate proxy.
- Disable antivirus temporarily, as a test.